An engineer joining a project team can be placed in that team's workspace from Python rather than by hand in the Claude Console. The script supplies the workspace ID, the engineer's `user_...` ID and a workspace role such as `workspace_developer`, and the Claude Admin API replies with a member record showing `user_id` and `workspace_role`. With a Claude Console organization, unset `ANTHROPIC_API_KEY` and export an access token as `ANTHROPIC_AUTH_TOKEN` before running it. The method doing the work is `add` on `client.organization.workspaces.members`.

```python
client = anthropic.Anthropic()

added = client.organization.workspaces.members.add(
    "wrkspc_01JwQvzr7rXLA5AGx3HKfFUJ",
    user_id="user_01WxYzAbCdEfGhJkMnPqRsTu",
    workspace_role="workspace_developer",
)

print(f"{added.user_id}: {added.workspace_role}")
```